**Opus model IDs in Claude Code**

Opus is a group of six Claude models supported in Claude Code, each selected by its model ID:

- Opus 5.5: `claude-opus-5-5`
- Opus 5: `claude-opus-5`
- Opus 4.8: `claude-opus-4-8`
- Opus 4.7: `claude-opus-4-7`
- Opus 4.6: `claude-opus-4-6`
- Opus 4.5: `claude-opus-4-5-20251101`

In a terminal, these IDs go after the `--model` flag for one session or into the `ANTHROPIC_MODEL` environment variable for a permanent default.

```bash
claude --model claude-opus-4-8
```